An organization owner in Claude for Government who wants to check a member's last login, role, seat tier, or usage against the five-hour and seven-day limits finds all of it for every member on the Users page of the admin view. A different question, what still stands between members and Claude, has its own page. Required steps and optional items, for example Assign seat tiers to members, are listed under Settings on Readiness.